A product manager at a manufacturer plans to build an agent first and ask other departments for help as needs come up. His engineering lead thinks this order will cost them a quarter and wants an argument to back her view.

Anthropic's article "Don't let infrastructure slow down your agent build" supplies one: requesting dependencies early accelerates the development life cycle. The reasoning is organizational. Each requirement, such as expert knowledge, production data or access to internal systems, often depends on another team, and waiting on that team creates a delay.

Those delays are cumulative, and the article says they ultimately add months to the time it takes to bring an agent to production. The practical step for the manager is to identify which teams hold the expertise, data and system access, and send those requests at the start, so gaps aren't discovered on the first eval run.